On macOS, a single Homebrew command puts the Lua language server on the machine:

```bash
brew install lua-language-server
```

This is the macOS installation step documented for a Claude Code plugin that provides code intelligence and diagnostics for `.lua` files. That plugin is lua-lsp, and the command comes from its README at `plugins/lua-lsp` in Anthropic's anthropics/claude-plugins-official repository on GitHub.